**`TelemetryDestinationDisabledReason` (Claude API)**

`TelemetryDestinationDisabledReason` tells why a telemetry destination, an OpenTelemetry destination registered with the Claude API, is disabled. The reason is `caller` when a caller disabled the destination. When the API disabled it automatically, the reason is `sustained_failure`, `invalid_address`, or `redirect`. Each has its own variant type:

```
TelemetryDestinationDisabledReason = TelemetryDestinationDisabledReasonCaller or TelemetryDestinationDisabledReasonSustainedFailure or TelemetryDestinationDisabledReasonInvalidAddress or TelemetryDestinationDisabledReasonRedirect
```